Amazon Bedrock AgentCore is described as IaaS (infrastructure as a service) for deploying and operating agents at scale. That description comes from Anthropic's financial services guide to building autonomous AI agents, which lists AgentCore among the services and solutions that support agentic development on AWS. The other entries on that list are Anthropic's Financial Analysis Solution, the Model Context Protocol and the Strands Agents SDK.